The plugin-settings skill, one of seven skills in the plugin-dev toolkit for Claude Code in Anthropic's claude-plugins-official GitHub repository, includes a reference on parsing `.claude/plugin-name.local.md` files in bash scripts. Such a file is markdown with YAML frontmatter, meaning a block of fields between two `---` markers, and the fields can be strings, numbers, booleans or lists. A markdown body follows and can be extracted separately for prompts, documentation or additional context.

```markdown
---
field1: value1
field2: "value with spaces"
numeric_field: 42
boolean_field: true
list_field: ["item1", "item2", "item3"]
---

# Markdown Content
```